# How to handle several tool calls from one Claude response (Messages API, Python)

A Messages API response can hold several `tool_use` blocks, each one a request from Claude to run a tool. These steps take such a response, `resp`, and produce the messages for the next request. They suit tools that only read data and don't depend on each other; tools that change data or need a set order might be better run one after another.

**Step 1: Gather the calls.** Filter the response content by block type so that no call is missed.

```python
calls = [b for b in resp.content if b.type == "tool_use"]
```

**Step 2: Label each result.** Write a function, `run_tool`, that runs one call and returns its result. The result is a `tool_result` block, and its `tool_use_id` must hold the id of the call it answers.

```python
result = {"type": "tool_result", "tool_use_id": call.id}
```

The function then fills in `result["content"]` with the tool's output and returns the block.

**Step 3: Run the calls together.** Give every call a thread of its own.

```python
with ThreadPoolExecutor() as pool:
    results = list(pool.map(run_tool, calls))
```

Lookups that spend most of their time waiting on another system gain from this, since their waits overlap rather than add up.

**Step 4: Reply once.** Append Claude's response as the assistant turn, then put the whole list of results into the single user message that follows it.

```python
messages.append({"role": "assistant", "content": resp.content})
messages.append({"role": "user", "content": results})
```

Check the counts before sending: each `tool_use` block gets exactly one `tool_result`. A response with three calls is answered by one user message with three results.